**My Ruby agent uses the Claude SDK tool runner and rejects some tool calls from the loop. `max_iterations` will still cap everything, right?**

Not for the turns that you take over. The Ruby tool runner (beta) runs the call-API, execute-tools, return-results cycle for you, and `max_iterations` bounds that loop. You can take over a turn, supplying the assistant message and a `tool_result` for every call yourself, by calling this inside `each_message`:

```ruby
runner.feed_messages(
  { role: "assistant", content: message.content },
  { role: "user", content: tool_results }
)
```

That does prevent the tool function from running. The catch is that `max_iterations` leaves those taken-over turns out of its count, so keep your own counter for them and enforce a limit on it.